# Final cleanup for Claude Code CLI users after a cloud provider move

Developers who use the Claude Code CLI need two changes when their organization winds down Claude Enterprise in favor of a cloud provider such as Amazon Bedrock or Microsoft Foundry. First, the server-managed settings are retired. Second, the providers are cut down to the new one, leaving out machines on which someone remains signed in to claude.ai in Claude Desktop. The managed setting that admins narrow for this is `allowedProviders`.